**Which credential reaches a plugin repository?**

Where the repository is hosted decides how claude.ai reads an organization's plugins. If it sits on a self-managed GitLab instance or on gitlab.com, an access token does the reading, and that token is held in the organization's GitLab configuration for the same host. For a company's GitHub Enterprise Server, the organization's GitHub Enterprise App is used. A repository on github.com is read by the Claude GitHub App. All three are the access paths of organization plugin sync.